The Omnicasa connector is one of the components included in the Omnicasa plugin for Claude. It connects to `mcp.omnicasa.com`. The plugin that contains it is listed in the Claude marketplace and lets users work in Claude with data from Omnicasa, a real estate CRM. Alongside the connector, the plugin includes three skills.